**We have one service in Go and another in PHP. What's the right way in each to null out an agent's `multiagent` config?**

Clearing the entire `multiagent` block (the settings for handing work to other agents) on a Claude Managed Agents agent means sending `"multiagent": null` in an update, and these two SDKs each have a specific form for it. Managed Agents is in beta.

In the Go SDK, set this field in the update parameters:

```go
Multiagent: param.NullStruct[anthropic.BetaManagedAgentsMultiagentParamsUnion]()
```

In the PHP SDK, pass the null as an extra body parameter through the request options of the update call:

```php
requestOptions: ['extraBodyParams' => ['multiagent' => null]]
```

Skipping the field in either language is a different request: an update preserves the fields it omits, so the stored block would stay in place.